`list_billing_invoices` is the Airwallex call that the invoice-chase skill in Anthropic's Small Business plugin uses to find unpaid invoices. It applies two filters:

```
status: FINALIZED
payment_status: UNPAID
```

Each returned row carries `amount_due`, `currency`, `due_at`, `days_until_due`, `billing_customer_id` and `hosted_url`, the pay page to put in the reminder. The `status` filter matters because Airwallex invoices that are `VOIDED` still report `UNPAID`; the filter drops them.